The ticket-deflector skill's refund-request example, in Anthropic's Small Business plugin, ends with a one-line report to the owner. It confirms three actions: the reply was sent, the refund was issued, and the HubSpot note was logged. The refund item carries both the amount and the transaction ID. With the example's made-up data, the line reads: "Reply sent to Sarah M. · Refund of USD 64.00 issued (PP-3847-XXXX) · HubSpot note logged."